Mutiny's internal design benchmark has two parts and was built to help the sales-asset startup choose a model for creative output. Part one measured tool-call accuracy. Part two, the more important of the pair, was a creative evaluation. CTO Nikhil Mathew explained it this way: "We take screenshots of the output and provide those to a different LLM to judge how well the user's original intent was captured and whether the output embodied the brand."